**Adding and listing versions of a skill in Go**

A skill's versions are reached at /v1/skills/{skill_id}/versions in Anthropic's API. A POST there adds one, and a GET there lists them. For Go developers on the Anthropic Go SDK, adding is the beta call `client.Beta.Skills.Versions.New`, producing an `*anthropic.BetaSkillVersion`. Listing is `client.Beta.Skills.Versions.List`, producing `*pagination.PageCursor[anthropic.BetaSkillVersion]`. Pass the ID of the skill as the second argument in either case.

```go
// newParams: anthropic.BetaSkillVersionNewParams
added, err := client.Beta.Skills.Versions.New(ctx, skillID, newParams)

// listParams: anthropic.BetaSkillVersionListParams
page, err := client.Beta.Skills.Versions.List(ctx, skillID, listParams)
```